# Pre-release checklist: an "uncap session" feature across SDKs

This list is for teams adding a control that removes the budget, the hard spend cap, from a Claude Managed Agents session. The feature is in beta under the header `managed-agents-2026-04-01`.

**1. The update sends the SDK's own null form.**

| Client | Removal syntax |
|---|---|
| JSON | `"budget": null` |
| Python | `budget=None` |
| TypeScript | `budget: null` |
| Ruby | `budget: nil` |
| C# | `Budget = null` |
| CLI | `--budget null` |
| Java | `.budget(Optional.empty())` |
| Rust | `.budget(Nullable::Null)` |
| PHP | `requestOptions: ['extraBodyParams' => ['budget' => null]]` |
| Go | `Budget: param.NullStruct[anthropic.BetaManagedAgentsBudgetLimitParam]()` |

**2. The confirmation dialog says that removal is permanent.** A session that loses its budget cannot be given a new one. Deployments differ, since a deployment's budget can be cleared and set again later, so wording written for deployments should not be reused.

**3. Success is verified.** In Python, `client.beta.sessions.update(session.id, budget=None)` returns a session whose `budget` is `None`. The resulting `session.updated` event carries `budget` as `null`.

**4. No extra nudge is sent for budget-paused work.** It resumes once the update is accepted.

**5. Workflow runs are tracked one by one.** Every run that the budget paused receives `workflow_run.status_running`. A run that an interrupt paused receives no such event, even when the interrupt was sent while the session was at its cap. For those runs, the feature follows the removal with a `user.message` asking the agent to continue its runs.

**6. An alternative is offered.** Operators who want a ceiling to remain are directed to change `max_list_cost` instead.